Your connection settings don't need to change when you restore a backup of self-hosted Claude Managed Agents, because the restore moves names rather than settings. With the backup loaded, the live database gives up its name and is kept on disk with `_upgraded` appended. The freshly loaded `<database>_restored` is renamed to fill that spot. This exchange of names, done on both Kubernetes and Docker Compose after the load finishes, is called swapping the databases.